**How do we buy Base44? We already have a commitment with Anthropic.**

Base44, the app-building platform powered by Claude, is available through the Claude Marketplace. An organization that has an existing Anthropic commitment can apply that commitment to Base44 there, so your current arrangement is relevant. The Base44 listing also states, "Everything runs on your existing Anthropic credits." The option to apply a commitment depends on already having one, which you do. For the purchase itself, the listing invites organizations to contact the team to find the right path for their situation.